**One attestation, two activities: a Security posture timeline**

Following a single control shows why the Security posture rules that a security information and event management (SIEM) system runs over Compliance API Activity Feed data filter on the actor.

**Monday.** An administrator decides to accept the risk of not meeting the control. The feed records an `org_security_control_attestation_updated` activity with `status` set to `accepted_risk`. This rule fires, so that a second person can review the decision:

```sql
type == "org_security_control_attestation_updated"
AND status == "accepted_risk"
AND actor.type != "system_actor"
```

**Some weeks later.** The control's current value changes and no longer matches the value the attestation was saved on. The attestation ends automatically, and a second activity arrives, possibly late, with `action` set to `lapsed`. A changed check result has the same effect; a passed end date (`review_date`) is not what `lapsed` reports. The lapse rule matches, and the team reviews the control that the activity names:

```sql
type == "org_security_control_attestation_updated"
AND action == "lapsed"
```

The second activity still carries `accepted_risk`, because an automatic change keeps the `status`. Nobody accepted anything, though. The `actor.type != "system_actor"` clause keeps the first rule quiet here, and the rule for controls attested as Failed carries the same clause for the same reason.

**When values change.** New values can appear in these fields. The first rule matches on `status` and does not list `action` values, which matters because a new `action` value can record an acceptance. Activities with an unlisted `control`, `action`, or `status` should not be dropped, and automatic changes are recognized by `actor.type` rather than by the value of `actor.service`.